**How do I get rid of the gray prompt suggestions in the Code tab? I flipped a setting a minute ago and my open session still shows them.**

The control you want in Claude Desktop is the **Prompt suggestions** toggle, found in **Settings > Code** or **Settings > Claude Code**. Switching it off stops the gray suggested next prompts in local, SSH, and WSL sessions.

If that's the toggle you changed, the delay is expected. The setting doesn't take hold in the middle of a running session; each session quits showing suggestions the next time it starts. So the one you have open may keep offering them until then.